The "Don't report these" list in `REVIEW.md` of anthropics/anthropic-sdk-go, the Anthropic SDK for Go, covers a missing runtime check of an API response, a missing runtime type check of input the caller's types cover, and missing client-side validation. Reviewers shouldn't suggest one as an idiom or for robustness either. There are two exceptions: a value that decides a security or permission question, and reading into an error body that may not be an object, where that read would otherwise throw (the fields it reads still pass through as-is). The list also includes what an application can do to its own process, credentials or telemetry.